**Surely PDFs and web pages can only be download links in a hillclimb report? I was about to convert mine to screenshots.**

Skip the conversion, because both can be viewed in place. In a hillclimb `report.html` built from a v2 `state.json`, an attachment of kind `html` is shown inside a sandboxed, scrollable iframe. One of kind `pdf` is shown in a scrollable embed that uses the browser's native viewer.

```json
[
  { "kind": "html", "ref": "inputs/landing.html" },
  { "kind": "pdf",  "ref": "inputs/manual.pdf" }
]
```

Both come with a Hide/Show toggle, as every kind does. Watch the file size, though: a `ref` path is inlined only when the file is under 2 MB, and a larger one becomes a download chip.